Benchmark results for the elapsed-time changes (telling a Claude agent that time matters and showing elapsed time on every request) were strongest on DRACO research tasks. There, a single Claude Opus 5.5 agent at `medium` effort took 47% less time and cost 60% less on the median task, while its average score was 4.1 points lower. The typical task took 14% less time on HLE and 7% less on an internal physics set, where the score was 3.0 points lower.